An MCP server can serve Agent Skills without supporting directory listings, and such a server is never sent a request to list a directory's children. Declaring the Skills Extension alone does not open it to `resources/directory/read`; that method has a second condition. Under SEP-2640, the Model Context Protocol proposal created 2026-04-23 that defines the extension, the server must also declare the capability setting named `directoryRead` before the call reaches it.